A small company runs its own OAuth 2.1 Authorization Server with no OpenID Connect (OIDC) support, and Tomás maintains it. Teams building Model Context Protocol (MCP) clients keep asking him for a way to say "please give this client long-lived access," and he assumes he would need to implement OIDC first.

SEP-2207, the MCP proposal created on 2026-02-04 and now Final, says otherwise. The `offline_access` scope originated in OIDC, but any OAuth 2.1 Authorization Server can adopt it as a mechanism that lets clients explicitly request refresh tokens. Tomás can adopt the convention on his existing server, and clients can detect it when `offline_access` appears in `scopes_supported` in his Authorization Server metadata. Because the proposal is a historical record, he should confirm requirements against the current MCP specification.